**Two numbering schemes compared: SDK errors and subscribe fail reasons**

The Zoom Video SDK for Windows reports trouble through two separate lists of numbers, both documented in the troubleshooting guide of the Zoom plugin for Claude. `ZoomVideoSDKErrors` holds the SDK's general result codes. Subscribe fail reasons are the codes given when the callback `onVideoCanvasSubscribeFail` fires. The same number means different things in each list.

| Number | `ZoomVideoSDKErrors` | Subscribe fail reason |
|---|---|---|
| 0 | Success | None |
| 1 | Wrong_Usage: API called incorrectly; check the API documentation | HasSubscribe1080POr720P: already have an HD subscription |
| 2 | Internal_Error: often video is not ready yet | HasSubscribeTwo720P: maximum of two 720p subscriptions |
| 3 | Uninitialize: call `initialize()` first | HasSubscribeExceededLimit: too many subscriptions |

The fail reasons continue with 4, HasSubscribeTwoShare, a maximum of two share subscriptions, and 5, HasSubscribeVideo1080POr720PAndOneShare, a combined limit. They end at 6, TooFrequentCall. The general list runs further and includes 9 (No_Impl, feature not implemented), 10 (Dont_Support_Feature, check the SDK version) and 100 (Unknown, check the logs).

Both lists have an entry for calling too often, under different numbers. In `ZoomVideoSDKErrors` it is code 8, Call_Too_Frequently, raised when an API is called too often. Among the fail reasons it is 6, which applies to subscribe calls. The guide gives the same remedy for each, a `Sleep(200)` between calls. For subscriptions it looks like this:

```cpp
canvas->subscribeWithView(hwnd1, ...);
Sleep(200);  // Add delay
canvas->subscribeWithView(hwnd2, ...);
```